**Worked example: moving from a test app to a second app**

A team uses Claude Platform OAuth linked billing (beta) to bill Claude API calls to customers' organizations. A customer has linked through the team's separate test app, and the team now creates a second app for real traffic.

**First failure.** Requests sent as the new app's operator service account return 403 `user_profile_billing_not_authorized`. The team checks the request first, since a request mistake is solved by correcting it and never by a new connection. A request must name the user profile that the customer linked and authenticate as the operator service account of the app they linked through, or with that connection's access token. The profile is right, but the customer linked through the test app only. The connection status for the new app confirms it with `not_connected`. A status of `disconnected` would have meant an ended connection, with the profile shown as **Unlinked** and the reason in `last_revoked_reason.type`.

**Serving the customer meanwhile.** Under either status, only the team can be billed until the customer links. It resends with `bill_to: "self"` in `billing_policy`, as its operator service account, because a customer's access token isn't the credential for this. The fallback is available since Anthropic hasn't limited the team's organization to billing customers.

**Second failure.** The customer approves the new app, and the code exchange returns `unauthorized_client`. The `error_description` names a workspace problem. Had it read `the client is not registered for this grant`, the app would lack an operator service account. In the Claude Console, the default workspace turns out not to be archived, but the service account isn't a member of it. The team selects the built-in **Default** workspace, where the account is a member, and exchanges the code again.